**How agents join a Zoom Cobrowse session**

Connecting a support agent to a Zoom Cobrowse session is a matter of placing an iframe on the agent's page. That is the approach in Step 4 of the Cobrowse SDK get-started guide shipped with the Zoom plugin for Claude, a partner-built plugin in anthropics/knowledge-work-plugins. The developer writes the surrounding page, and what appears inside the frame is served by Zoom: the Zoom-hosted agent portal.